Signing with AWS credentials, through curl's `--aws-sigv4` option, is how this model lookup authenticates. The AWS region appears twice, once in the host name and once in the signing string, and the workspace ID travels as a header.

```bash
curl https://aws-external-anthropic.$AWS_REGION.api.aws/v1/models/$MODEL_ID \
    -H 'anthropic-version: 2026-10-21' \
    --aws-sigv4 "aws:amz:$AWS_REGION:aws-external-anthropic" \
    --user "$AWS_ACCESS_KEY_ID:$AWS_SECRET_ACCESS_KEY" \
    -H "x-amz-security-token: $AWS_SESSION_TOKEN" \
    -H "anthropic-workspace-id: $ANTHROPIC_AWS_WORKSPACE_ID"
```

That form is the Claude Models API's Get a Model request as made on Claude Platform on AWS.